When a business owner asks Claude directly for a sales brief, the owner should receive that brief and should not be sent somewhere else. Anthropic's Small Business plugin includes a router that understands plain English and picks a skill for a request, but a direct request of this kind calls for no further redirection. Claude runs the skill and hands back the result, following the "Direct invocation" rule of the content-strategy skill.